A relocation-advice product sets its lead agent's searches to the US and gives a housing helper a Canadian location. A second helper, called by the housing one, has no location at all. The developer wonders which country each search will reflect.

In multiagent Claude Managed Agents sessions, domain lists combine across agents, but two web settings do not. They are `user_location` (the approximate location for `web_search`) and `max_content_tokens` (the cap on text that `web_fetch` brings into context). For each, one value is picked in this order: the agent's own, then its caller's, then the coordinator's.

The housing helper therefore uses its own value:

```json
"user_location": { "type": "approximate", "country": "CA" }
```

The second helper takes that value from its caller. The coordinator, which is the lead agent, stays on `US`. Roster entries written as `{"type": "self"}` follow the coordinator.